Tomás has just been handed a key and asked to confirm, from a terminal, that he can see his company's Claude groups. He has no client code yet and is unsure where in the request the key belongs.

One `curl` command against the Claude API's List Compliance Groups endpoint does the job. The documented example sends a compliance API key as a Bearer token, which means the key follows the word `Bearer` in the `Authorization` header. It reads the key from the environment variable `ANTHROPIC_COMPLIANCE_API_KEY` and sets the required `anthropic-version` header to `2026-10-21`:

```bash
curl https://api.anthropic.com/v1/compliance/groups \
    -H 'anthropic-version: 2026-10-21' \
    -H "Authorization: Bearer $ANTHROPIC_COMPLIANCE_API_KEY"
```

Tomás puts his key in that variable and runs the command. A 200 response is JSON holding `data`, `has_more` and `next_page`.